The share of a Messages API response's output that went to thinking can be found in OpenTelemetry traces from the Claude API and the Anthropic SDK. On the `anthropic.messages.create` span, that count is `gen_ai.usage.reasoning.output_tokens`. Because thinking tokens already belong to the output tokens, adding this number to `gen_ai.usage.output_tokens` would count them twice. A missing attribute doesn't prove that no thinking happened: it is left off whenever thinking tokens have no separate count, as with a model whose responses carry no output token details.